Dolores manages developer workstations for an insurance software firm. `/status` in Claude Code has named an old `AWS_ACCESS_KEY_ID` as the reason terminals skip the company's central connection, and nobody needs that key anymore.

The conflict arises when a computer's managed settings set a cloud credential and the base URL in the Enterprise Admin Console isn't the cloud provider's own service address. One fix is to delete the credential from the managed settings and then ask developers to start Claude Code again.

Deleting it from the settings doesn't disable it. Sessions, background jobs, and programs that already hold the credential can keep using it, including at the organization's base URL. Because Dolores wants the key to stop working on developers' computers, she also revokes it at the cloud provider, which in her case is AWS.